**I'm building a dashboard for failed calls on message threads. Which field identifies the failure, and should those calls be counted toward token usage?**

Read `error.details.error_code`. Message threads, a Claude API beta enabled by the `message-threads-2026-08-12` header, keep a conversation on the server and define five codes: `thread_not_found`, `thread_fingerprint_mismatch`, `thread_already_continued`, `thread_continue_in_flight` and `thread_unsupported_request`. The broader `error.type` field is `not_found_error` for `thread_not_found`, which is the 404, and `invalid_request_error` for the other four, which are 400s.

Leave these calls out of your token totals. All five errors come back before the model runs, so no tokens are used. The stored thread stays exactly as it was, and its expiry time is neither extended nor shortened.